# Field Reference: The `budget` Object on a Claude Managed Agents Session

Claude Managed Agents (beta header `managed-agents-2026-04-01`) lets a session carry a hard spend cap. The cap is described by a `budget` object, shown here as raw JSON for cURL requests:

```json
"budget": {
  "type": "limit",
  "max_list_cost": { "amount": "2500", "currency": "USD" }
}
```

| Field | Value | Notes |
|---|---|---|
| `type` | `"limit"` | Marks the object as a spend cap. |
| `max_list_cost.amount` | quoted integer, e.g. `"2500"` | Counted in minor currency units, meaning cents. `"2500"` is $25.00 and `"4000"` is $40.00. |
| `max_list_cost.currency` | `"USD"` | No other currency is accepted. |

**How spend is measured.** The cap is compared against list prices, which is why the field is named `max_list_cost`.

**Where the object is sent.**

- `POST https://api.anthropic.com/v1/sessions` with the object above creates a session that cannot spend past $25.00. Budgets are create-only, so this request is the one opportunity to give a session a budget.
- `POST https://api.anthropic.com/v1/sessions/$SESSION_ID` with a fresh `"type": "limit"` object replaces the cap on a session that already has one. The new figure has to be above the list cost the session has consumed.
- The same session URL with the body `{"budget": null}` deletes the cap altogether. The deletion is permanent.

**Headers.** Every call above carries `Content-Type: application/json`, `x-api-key` with your API key, `anthropic-version: 2026-10-21` and `anthropic-beta: managed-agents-2026-04-01`.

**Converting from dollars.** Multiply by 100 and wrap the result in quotes. A $7.50 cap becomes `"750"`. Writing `"25"` when $25.00 was intended produces a cap of twenty-five cents.